Agentic search, the way Claude Code explores code by reading files, grepping and following references, avoids the stale results of index-based tools, according to Anthropic's May 14, 2026 article on large codebases. It has no embedding pipeline or centralized index, and every developer's instance works from the live codebase. Anthropic names a tradeoff: the method works best when Claude has enough starting context, layered through CLAUDE.md files and skills, to know where to look. A request to find every instance of a vague pattern across a billion-line codebase hits context-window limits before the work begins.